# Troubleshooting: The Claude and LlamaIndex RAG Notebook Stops Early

This entry applies to the Python notebook "RAG pipeline with LlamaIndex" in the Claude Cookbook (March 1, 2024), which uses Claude Opus 5.5 for retrieval-augmented generation (RAG). If your copy doesn't reach the query step, compare your setup with the notebook's on the following points.

**Are all three packages installed?** The notebook installs `llama-index` along with two more packages, one for Anthropic LLMs and one for Hugging Face embeddings:

```python
%pip install llama-index
%pip install llama-index-llms-anthropic
%pip install llama-index-embeddings-huggingface
```

**Is the key still a placeholder?** The Claude API key is supplied through an environment variable named `ANTHROPIC_API_KEY`. Check the spelling of that name, and confirm that you replaced the quoted text with a real key:

```python
import os
os.environ["ANTHROPIC_API_KEY"] = "YOUR Claude API KEY"
```

**Did the sample file arrive?** The data is a Paul Graham essay hosted in the run-llama/llama_index GitHub repository. The notebook creates the folder first and then downloads into it:

```python
!mkdir -p 'data/paul_graham/'
!wget 'https://raw.githubusercontent.com/run-llama/llama_index/main/docs/examples/data/paul_graham/paul_graham_essay.txt' -O 'data/paul_graham/paul_graham_essay.txt'
```

In the logged run dated 2024-03-08, the server returned `200 OK` and the saved file was 75042 bytes.

**Does the reader point at the folder?** The notebook gives `SimpleDirectoryReader`, imported from `llama_index.core`, the directory path and not the path of the essay file, then calls `load_data()`:

```python
from llama_index.core import SimpleDirectoryReader

documents = SimpleDirectoryReader("./data/paul_graham").load_data()
```

Make sure this directory is the one that `wget` wrote to.